Every evening, staff at a chain of pet shops fill in a closing checklist, and last month they answered a questionnaire about break times. Priya, the area manager, wants to read what people submitted in words she can understand straight away.

The shops collect these through Oneteam, and Oneteam's connector in the Claude marketplace has features for forms and surveys. Claude can list forms and surveys and read submissions, with answers resolved to human-readable values. That last point matters to Priya, because the answers arrive in a form a person can read. The connector's tools include `list_forms`, `list_surveys` and `get_form_submissions`.

She could ask Claude to list the forms in her organisation, pick out the closing checklist, and read its submissions. She could then ask for the list of surveys to locate the questionnaire about break times.